Kenji, a QA engineer who rarely touches Maven, has cloned the Java web-search chatbot and exported his Anthropic and Brave keys. Now he is staring at the project folder, unsure how to turn it into something he can type questions into.

The Spring AI Brave Search chatbot, the Java example client for the Model Context Protocol (MCP), is built with one command and can be started in either of two ways. He can build it and run the resulting jar:

```bash
./mvnw clean install
java -jar ./target/ai-mcp-brave-chatbot-0.0.1-SNAPSHOT.jar
```

Or he can launch it through Maven:

```bash
./mvnw spring-boot:run
```

Either route opens an interactive chat session in the terminal. Kenji can then ask questions, and the chatbot uses Brave Search when it needs information from the internet to answer them.